Fifteen minutes of setup gives the Regulatory Counsel Plugin a full watchlist, materiality thresholds, feed cadence, a policy library index and comment-period sources. These come on top of what 2 minutes records: the user's role, practice setting and primary regulatory regime. Choosing the short version is not final, since `/regulatory-legal:cold-start-interview --full` upgrades it at any time. The quick-or-full choice is presented by the `cold-start-interview` skill of `regulatory-legal` in anthropics/claude-for-legal.